Permission rules sent to a running TypeScript Agent SDK session in one call disappear when a later call sends `permissions` again without them. The newer object takes the place of the older one in full, because merging happens only at the level of top-level keys. Any rules that should survive have to be repeated in the later `permissions` object. This shallow merge is how repeated calls to `applyFlagSettings()` combine in streaming input mode.